Priya writes automation for a furniture retailer. Her report shows when a Slack channel's Claude setting comes from the channel itself, and she needs to know what kind of identifier she will get in that case so that she can label the column correctly.

In the Anthropic Terraform provider (public beta), the `anthropic_beta_claude_tag_slack_channel` data source reads a Slack channel set up for Claude Tag, and its `sources` block gives the settings level each value comes from. The level for the channel itself is `slack_channel`, as in `sources.guest_policy.slack_channel` and `sources.instructions.slack_channel`. It holds one read-only string, `slack_channel_id`, which is the channel's identifier and starts with `slch_`.

That value is not Slack's own identifier. Slack's identifier for the channel starts with `C` or `G`, such as `C0456EFGH`, and appears in the data source's `slack.channel_id`. The `slch_` prefix is the one that the data source's `id` argument uses.